**Q: How are damages measured for a design patent, and will the ip-legal triage skill put a number on them?**

Under 35 U.S.C. §289, design patent damages are the infringer's total profits on the "article of manufacture," which can be the whole product or a component. The infringement-triage skill in Anthropic's claude-for-legal ip-legal plugin cites *Samsung Electronics Co. v. Apple Inc.*, 580 U.S. 53 (2016), on this point. The analysis is separate from the reasonable-royalty or lost-profits analysis used for utility patents. As for a number, the skill will not supply one: it tells Claude to flag §289 total-profit damages but not to compute them, because that is specialist work.